**Keeping design decisions for later conversations**

By the end of a design session with Claude, the chat holds decisions about colors, type and style that are worth reusing. To turn them into lasting knowledge, the user asks Claude to compile exact hex codes with usage rules, typography specifications and aesthetic principles into a brand guidelines document. Supplying that file as reference carries the decisions into later projects with Claude.